Ticket text goes in, and two strings come out: a one-sentence summary of the request and an intent label such as `Order Tracking`. Between those ends, Anthropic's deployed Python ticket router inserts the ticket into a classification prompt, calls Claude Haiku 5.5 through the Claude API, and uses regular expressions to pull each part from its XML tags. A declined request produces an error instead of a result. All of this lives in `classify_support_request(ticket_contents)`, whose final line is `return summary, intent`, so a caller unpacks the pair like this:

```python
summary, intent = classify_support_request(ticket_contents)
```